At a screening visit, a man tells the study coordinator that he wants to join the drug trial but dislikes the idea of his blood being kept for research nobody has planned yet. He asks whether saying no to that would shut him out.

If the protocol follows the clinical-trial-protocol skill in Anthropic's anthropics/healthcare repository, it would not. The skill's guidance for protocol Section 10.4, "Future Use of Stored Specimens and Data", treats consent for future research as optional. That consent is collected in a separate section of the informed consent form (ICF) or on a separate consent form altogether. A participant may consent to the study and decline future use, and because the choice is voluntary, declining has no impact on study participation. Protocols the skill generates are preliminary and do not constitute FDA or institutional review board approval.